**Q: Set `builtinBrowserEnabled` to `true` on my laptop and restarted Claude Desktop 3P. Browser still off. We use a bootstrap server, if that matters.**

It matters, and it explains what you see. When devices running Claude Desktop on third-party (3P) use a bootstrap server, `builtinBrowserEnabled` has to be part of the configuration that the server returns. A value set only on the device leaves the built-in browser off.

Add the key with the value `true` to the configuration your bootstrap server hands out. Then restart Claude Desktop, because the built-in browser turns on only after a restart. Once it is on, tasks and Code sessions show the **Browser** pane.